**Who a federated access token acts as**

Access tokens minted through an Anthropic federation rule act as a service account, which is currently the only kind of identity that a rule can point to. The configuration identifies the account by its tagged `svac_` ID, placed in `service_account_id` inside a `service_account` object. That object is the content of the required `target` argument of `anthropic_federation_rule` in the Anthropic Terraform provider (public beta), shown here with a placeholder ID:

```terraform
target = {
  service_account = { service_account_id = "svac_01SDCCSbTxrXDpWc1phhtcfK" }
}
```